**Code review: certificate script and proxy config for an MCP tunnel**

This change sets up MCP tunnels on Claude Platform (research preview) with Docker Compose, using the manual flow without programmatic access. The submitted script creates its certificate authority (CA) and extension file like this:

```bash
openssl req -x509 -newkey rsa:2048 -nodes \
  -keyout data/ca.key -out data/ca.crt \
  -days 3650 -subj "/CN=mcp-tunnel-ca"

cat > data/tls.ext <<EOF
subjectAltName = DNS:${TUNNEL_DOMAIN}
EOF
```

**The CA depends on distribution defaults.** Add `-addext` options for `basicConstraints=critical,CA:TRUE`, `keyUsage=critical,keyCertSign,cRLSign` and `subjectKeyIdentifier=hash`. With them, the self-signed CA satisfies the certificate requirements no matter what `openssl.cnf` holds.

**The wildcard is missing.** A tunnel server certificate must list `*.<tunnel-domain>` as a Subject Alternative Name. Use these three lines:

```
subjectAltName = DNS:${TUNNEL_DOMAIN},DNS:*.${TUNNEL_DOMAIN}
authorityKeyIdentifier = keyid,issuer
extendedKeyUsage = serverAuth
```

**The signing step is correct.** Please keep it as submitted:

```bash
openssl x509 -req -in /tmp/server.csr \
  -CA data/ca.crt -CAkey data/ca.key -CAcreateserial \
  -out data/tls.crt -days 90 \
  -extfile data/tls.ext
```

It issues a 90-day certificate. Switching to `-copy_extensions` would require OpenSSL 3.0 or newer, while `-extfile` also works on 1.1.x.

**The routes have the wrong shape.** The submitted `config/mcp-proxy.yaml` contains a list:

```yaml
routes:
  - echo: http://hello-mcp:9000
```

The proxy expects a flat map from subdomain to upstream URL, so drop the dash:

```yaml
routes:
  echo: http://hello-mcp:9000
```

That entry targets the sample MCP server, so add your own servers or replace it.